**Q: So in anthropics/cwc-long-running-agents the agent has to actually read something like a screenshot before it may update the results file? And is that gate production-ready?**

You have the first part right. The only evidence that counts is a file matching the patterns in `track-read.sh`: screenshots, console logs and result files. A `PreToolUse` hook denies any write to the results file unless the agent has first opened one of those files with the Read tool. In the README's words, "The agent can't claim success it hasn't observed." The gate is not production-ready as shipped, though. The hook is intentionally simple, and comments in `verify-gate.sh` note the gaps that a production version would close.